A documentary producer is preparing a film about a U.S. lawsuit. He needs more than the final ruling: he wants the history of the case, some background on the judge, what the lawyers argued before the court, and citation information for the decision. He wonders whether one connection for Claude covers all of these materials.

According to its Claude marketplace listing, the CourtListener plugin gives Claude access to millions of U.S. court opinions, PACER dockets, judge profiles, oral arguments and citation data. Those five kinds of material line up with his list: opinions for the ruling, dockets (a court's running record of a case) for the history, judge profiles for background, oral arguments for the courtroom debate, and citation data for the references. The material comes from CourtListener, the Free Law Project's legal research platform, and he connects it through "Add to Claude" on the listing.